**Q: My vendors get paid all sorts of ways. How does the ap-processor skill organize that in a payment proposal?**

The ap-processor skill in Anthropic's Small Business plugin groups a proposed payment run by how each vendor gets paid. It names four methods: ACH, check, card and vendor portal. If some vendors take ACH and others take checks, the proposal puts them in separate groups.

Grouping is part of the proposal only. The skill stages and proposes, and the owner executes the payment in their bank or ledger. One rule about cards applies separately: anything already paid by card through Ramp or Expensify is excluded from the run automatically, and Claude is told to say what was excluded and why.